**`--scaffold`, `--trust-plugin`, and `--mocks` in `claude plugin eval`**

Three options of `claude plugin eval` (Claude Code v2.1.269 or later) adjust how runs are set up. `--scaffold` runs each case's `scaffold_script` and is off by default. `--trust-plugin` skips the first-run trust prompt, is meant for CI, and is also off by default. `--mocks <mode>` controls mocking of MCP servers and accepts `record`, the default, or `off`.

```bash
claude plugin eval --scaffold --trust-plugin --mocks off
```